Hana has just inherited the administration of a retailer's Claude Enterprise organization. Nobody left notes on whether teams have separate coding-tool configurations, whether usage numbers are being collected, or what retention arrangement applies.

Three booleans from the Compliance API endpoint `GET /v1/compliance/organizations/{organization_id}/settings` fill the gaps. `claude_code_managed_settings_group_based` reports whether groups of members have their own Claude Code managed settings in place of one configuration for the organization. `claude_code_metrics_logging_enabled`, labeled "Claude Code analytics", reports whether Claude Code sends usage metrics for the organization's analytics. `claude_enterprise_claude_code_zero_data_retention_enabled` reports whether zero data retention applies to Claude Code. That last setting is reported for Claude Enterprise organizations and states whether the arrangement is in place at the organization level. A retention setting on an individual workspace is not reflected.